A developer maintains a Ruby back office for a furniture wholesaler and wants Claude to answer stock questions by calling the company's own lookup functions. Her first plan is to adopt the Agent SDK, which she has seen mentioned in other projects, and she cannot find a Ruby release of it.

She cannot find one because the Agent SDK is not yet available for Ruby. The Anthropic Ruby SDK does support the Claude API, so the back office can send requests to Claude directly from its existing language. For her work with tools, the Ruby SDK offers a tool runner, which is in beta and is reached through the beta namespace of the client: `client.beta.messages.tool_runner()`. Here `client` is an instance of `Anthropic::Client`. She builds the stock assistant on the Ruby SDK and notes in her design that the tool runner has beta status.